**We have Claude Platform on AWS workspaces in two regions. I planned one nightly call to the old `cost_report` to cover everything. Will that work?**

That plan fails on two counts. First, the legacy Admin API reports (`GET /v1/organizations/cost_report` and `GET /v1/organizations/usage_report/messages`) aren't available on Claude Platform on AWS. Use the beta Usage and Cost Analytics API instead: `/v1/organizations/analytics/cost` for dollars and `/v1/organizations/analytics/usage` for token and request counts.

Second, one call won't span regions. On this platform, a request includes only the workspaces located in the region of the endpoint that received it, so two regions mean a request to each regional endpoint.

Access is granted through IAM. The actions that authorize these calls are `ListAccountUsage` and `ListAccountCost`.